The ip-legal `cold-start-interview` skill, part of Anthropic's claude-for-legal repository, directs Claude to ask the lawyer for five kinds of practice documents:

- a portfolio list, or an export from an IP management system
- brand guidelines
- cease-and-desist (C&D) templates
- the enforcement playbook
- the open source (OSS) policy

The lawyer can supply them as file paths, Google Drive links or IP-management record IDs.